**Computer use tool: implementation checklist**

The computer use tool lets Claude control a desktop through the Claude API, while your application runs every call. Implementing `computer_toolset_20260801` yourself is a four-step job:

1. Set up a computing environment that has a display.
2. Write action handlers, the functions that carry out each action type Claude might request.
3. Process Claude's tool calls by extracting them from each response and running them.
4. Put steps 2 and 3 inside an agent loop that returns the results to Claude and repeats.

The Python and TypeScript SDKs also have a computer toolset class, in beta; this checklist applies when you handle the calls yourself.